**Self-test: MCP tunnel deployment with Helm**

These questions cover MCP tunnels on Claude Platform, a research preview feature. "Programmatic" means that the chart's setup component provisions credentials through Workload Identity Federation, and "manual" means that you provision them.

**1. Where is the chart, and which commands use it?**
It is at `oci://us-docker.pkg.dev/anthropic-public-registry/charts/mcp-tunnel`. Both modes run `helm show values` to produce `values.yaml`, `helm template` to produce `rendered.yaml` for review, and finally `helm install`. Each carries `--version 2.1.0`.

**2. In a programmatic install, which is sensitive: `api.wif.organizationId` or the `mcp-tunnel` Secret?**
The Secret, because it contains the tunnel token and TLS private keys. Its namespace should get your organization's normal Secret protections. The `api.wif.*` values are identifiers and are harmless in Helm release-history Secrets.

**3. What is missing from this manual certificate authority (CA) command?**

```bash
openssl req -x509 -newkey rsa:2048 -nodes \
  -keyout data/ca.key -out data/ca.crt \
  -days 3650 -subj "/CN=mcp-tunnel-ca"
```

It lacks three `-addext` options: `"basicConstraints=critical,CA:TRUE"`, `"keyUsage=critical,keyCertSign,cRLSign"` and `"subjectKeyIdentifier=hash"`. Stating them makes the CA satisfy the certificate requirements independently of the distribution's `openssl.cnf` defaults.

**4. A manual server certificate's extension file has `subjectAltName = DNS:${TUNNEL_DOMAIN}`. Is that enough?**
No. The subject alternative name must include `*.<tunnel-domain>`. The full file reads:

```
subjectAltName = DNS:${TUNNEL_DOMAIN},DNS:*.${TUNNEL_DOMAIN}
authorityKeyIdentifier = keyid,issuer
extendedKeyUsage = serverAuth
```

**5. If the proxy listens on plain WebSocket, what is that certificate for?**
It serves the inner TLS, which is carried inside the WebSocket stream.